Listing a site once is not enough when a Claude Managed Agents environment restricts the web tools through its networking. The site goes in `allowed_domains` for the enabled tool and also in the environment's `allowed_hosts`. This double listing applies under one `networking` choice, `limited`, which is the only choice that constrains `web_search` and `web_fetch`. With any other `networking` value, the environment places no restriction on those two tools.